Hyosup Bae, Director and Head of Build Center at LG CNS, summarized his harness design advice as "Trust the model." A harness is the orchestration layer built around Claude Code. Bae said: "Building an overly thick harness to prevent every possible failure constrains the model's performance and increases token consumption." LG CNS instead uses a thin, multi-layered harness with lightweight layers for validation, context scoping and quality checks.